**Static bearer authentication in the Anthropic Terraform provider**

The Anthropic Terraform provider, which is in public beta, manages an Anthropic organization and its Claude Managed Agents resources as code. One of its resources, `anthropic_beta_vault_credential`, represents a credential stored in a vault. The resource's required `auth` argument holds the authentication configuration, and `static_bearer` is one of the nested blocks that `auth` accepts, alongside `environment_variable` and `mcp_oauth`.

Three arguments make up `auth.static_bearer`, and the schema lists all of them as optional: `mcp_server_url`, `token_wo` and `token_wo_version`. The first identifies a server, the second carries a secret, and the third is a number that accompanies the secret.

`mcp_server_url` is a String marked Sensitive. It gives the URL of the MCP server that the credential authenticates against. Terraform cannot update it in place, so a different URL replaces the resource, meaning that the credential is destroyed and re-created.

`token_wo` is also a Sensitive String, and it is write-only as well. It contains the static bearer token that is sent to the MCP server, for example an API key or a personal access token. A write-only argument is never stored in Terraform state or shown in plan output, and setting one needs Terraform 1.11 or later.

A configuration that fills in all three arguments looks like this:

```terraform
resource "anthropic_beta_vault_credential" "example_beta_vault_credential" {
  vault_id = anthropic_beta_vault.example_beta_vault.id
  auth = {
    static_bearer = {
      token_wo         = "bearer_exampletoken"
      token_wo_version = 1
      mcp_server_url   = "https://example-server.modelcontextprotocol.io/sse"
    }
  }
  display_name = "Example credential"
  metadata     = { environment = "production" }
}
```